November 6, 2024 is the date on which Anthropic retired two groups of early models from Claude Platform: the Claude 1 models and the Instant models. For Claude 1, developers had advance notice, because Anthropic had made the deprecation announcement earlier that year, on September 4, 2024.